Before upgrading a beekeeping club's question-and-answer tool, a volunteer developer decides to scan the app's saved Claude requests for anything that would stop working, but doesn't know what to search for.

Claude API version `2026-10-21`, selected through the `anthropic-version` header, made the Messages API reject three kinds of request with a 400 error:

1. A request that sends `temperature`, `top_p` or `top_k`. These parameters were removed, and the error occurs on every model.
2. A request with a `document` block placed directly in an `assistant` message.
3. A request whose `user` message has a `text` block with a non-empty `citations` array, either directly or inside a `search_result` block.

These three patterns are the volunteer's search list. Each match needs the parameter, the misplaced block or the citations taken out of the request before the tool switches its header to `2026-10-21`.